Scores and token usage can be set side by side for two cases: Claude API conversations that drop `thinking` blocks and those that keep them. Blocks stop being valid under preserved thinking when the `system` prompt, `tools`, or preceding messages change. Claude Code makes this comparison if the project includes an eval, as an addition to the five regular steps of `/claude-api preserved-thinking-migration` in the `claude-api` skill.